"Never try to browse the web," reads a line in the system prompt of a subtitle-timing agent. Its developer added it because the sandbox has limited networking and lookups came back empty. Switching those tools off in configuration is more direct.

In the Anthropic Terraform provider (beta), an `anthropic_beta_agent` resource for Claude Managed Agents takes a `configs` list inside `agent_toolset_20260401`, the built-in toolset. Each entry is an object keyed by one tool's name:

```hcl
tools = [
  {
    agent_toolset_20260401 = {
      configs = [
        { web_search = { enabled = false } },
        { web_fetch = { enabled = false } },
      ]
    }
  },
]
```

The provider's quickstart disables the same two tools for the same reason. An environment's limited networking covers web search and web fetch, and without `allowed_hosts` they would produce no search results or pages.